**Worked Example: An Engraved Cutting Board with Create Listing for Etsy**

Suppose an Etsy seller makes wooden cutting boards in two sizes and two styles and engraves a name on request. Four skills from Create Listing for Etsy, a plugin in the Claude marketplace, fit this product.

**The listing itself.** The seller has a photo of the board. The listing-from-photo skill works from a product photo or a few facts and creates a complete Etsy listing: title, 13 tags, description and category. It saves the listing as a draft only after approval.

**The gaps.** If the seller wonders what is missing, what Etsy requires or why a draft could not be created, missing-facts-check applies. It checks which facts the listing still needs before it can be saved as a draft and asks for those alone.

**The variations.** Two sizes and two styles give four combinations. The add-options-and-sizes skill sets up options such as size, colour or style, with a price and stock for each combination. The seller can therefore charge different prices within one listing, for example more for the larger board.

**The engraving.** The add-personalization skill sets up personalization fields, which can be a name to engrave, a choice list or a photo upload. For this board, the name to engrave is the matching field. The skill adds clear instructions, and an extra price is optional, so the seller can charge for engraving or leave the price as it is. This skill is meant for sellers of custom or personalized items.